The compiler never complained about a dental-lab order tracker's calls to the Claude API, so its developer wrote no error handling. Then the office router dropped its connection, and the Java process stopped with a stack trace.

Failed requests in the Anthropic Java SDK raise unchecked exceptions, which Java does not force callers to catch. Every one is a subclass of `AnthropicException`, whether the connection failed or the API sent back an error response. The exceptions for error responses also share a narrower parent, `AnthropicServiceException`. Catching the narrower class first separates the two situations:

```java
try {
    Message message = client.messages().create(params);
} catch (AnthropicServiceException e) {
    IO.println("The API returned an error response");
} catch (AnthropicException e) {
    IO.println("The request failed another way, such as a lost connection");
}
```

`IO.println()` is JDK 25 style; earlier Java versions use `System.out.println(...)`.